Windsor.ai Ads and Marketing Data is a plugin listed in the Claude marketplace on claude.com. It lets users analyze advertising and marketing data through Windsor.ai, and its listing names three places where that analysis happens: Claude, Cowork and Claude Code. The data comes from Windsor.ai's sources, which include ad platforms such as Google Ads and Meta Ads (Facebook Ads) and analytics tools such as Google Analytics 4.